**Q: I've always connected rmcp clients with plain `serve`. It picks the newest MCP protocol automatically, doesn't it?**

It doesn't. In `rmcp`, the Rust SDK for the Model Context Protocol (MCP), `serve` on its own only ever performs the legacy handshake. Under that handshake a server cannot offer features of the 2026-07-28 revision. One example is an array-rooted `outputSchema`, meaning a tool's result schema whose root is an array.

The Rust client in MCP's client tutorial uses `serve_with_lifecycle` in `Auto` mode for this reason:

```rust
let session = config
    .serve_with_lifecycle(
        process,
        ClientLifecycleMode::Auto {
            preferred_versions: vec![ProtocolVersion::V_2026_07_28],
            legacy_version: Some(ProtocolVersion::V_2025_11_25),
        },
    )
    .await?;
```

Here `config` is a `ClientConfig` and `process` is the server's child-process transport. `Auto` probes `server/discover` and keeps the 2025-11-25 `initialize` handshake as its fallback.